A logistics company calls Claude on Amazon Bedrock for its dispatch assistant. Its error handler searches messages for `does not belong to this organization`, and it never fires, even when a retry after a refusal is sent with the wrong credentials. The logs show a 400 `invalid_request_error` with slightly different wording:

```text
fallback_credit_token: does not belong to this account
```

This is the wrong-organization error of fallback credit, the beta feature (header `fallback-credit-2026-07-01`) whose token lets a refused request be retried on another model without caching the conversation at cost twice. On Amazon Bedrock and on Claude Models on Google Cloud (Google managed), that message ends with `this account` in place of `this organization`. Both platforms bind the token to the caller identity.

The handler should match this wording too. The remedy is unchanged: send the retry with the same credentials that sent the refused request.